The Message Batches API does not promise that a batch will finish. Processing might take up to 24 hours, many batches complete earlier, and some can expire without completing inside that period. The actual duration follows from the size of the batch, the demand at that moment and the developer's own request volume. Code that submits a Message Batch should therefore handle expiry as a possible outcome.